# Troubleshooting: Claude Code can't reach an external service or custom tool

**Symptom.** You want Claude Code to work with an outside service or with a tool you wrote, but that functionality isn't among Claude's built-in capabilities.

**Background.** Claude Code connects to external services and tools through the Model Context Protocol (MCP). The functionality comes from MCP servers, which provide specific tools, resources or integrations. Connecting a server is how you add custom functionality beyond what is built in.

**Check 1: Do you have a server for this job?** Find or build an MCP server that provides the tool, resource or integration you need. The MCP ecosystem includes servers for many common development tools and services, and you can write a custom one.

**Check 2: Did you register it?** A server is added to Claude Code from the command line:

```bash
claude mcp add [server-name] [command-to-start-server]
```

**Check 3: Are the arguments complete and in order?** The command takes two things after `claude mcp add`. The server's name comes first, and the command that starts the server follows. Compare the second part with the command that actually launches your server.

**Check 4: Has Claude Code started since you registered the server?** The automatic connection to a registered server takes place when Claude Code starts up. After running `claude mcp add`, start Claude Code so that it connects.

**Expected result.** With the server registered, Claude Code connects to it automatically on startup, and the functionality that the server exposes is available to Claude.